**Runbook: Resuming a Stalled Compliance API Activity Feed Collector**

Use this entry when the job that copies the Compliance API Activity Feed into a SIEM has been down and must be brought back to the present.

1. **Load the saved cursor.** The cursor is the `first_id` kept from the final response of the last completed catch-up.
2. **Page forward.** Walk pages by `before_id` and continue as long as `has_more` is `true`.
3. **Recognize the end.** A response with `has_more` set to `false` means the collector has reached real time. Its `first_id` becomes the new cursor.
4. **Check the ordering.** The feed returns the newest activities first. Where two share a `created_at` value, activity ID decides their order.
5. **Rebuild correlations.** Join the recovered `Activity` records to SIEM data on these five fields: `actor.user_id`, `actor.email_address`, `actor.ip_address`, `actor.user_agent`, and `created_at`.

**Gaps that the outage did not cause.** Two absences are normal and need no rerun.

The first is conversation text. The Activity Feed holds resource events and carries neither prompts nor responses. If the workload is a Claude Console or Claude API workload authenticated with an API key, the Compliance API offers no message content at all, apart from flagged messages returned by the Safety Cases API.

The second is scheduled task management. A user who creates, edits, or deletes a Cowork scheduled task or a Claude Code cloud scheduled task produces no Activity Feed entry, and no Compliance API endpoint lists an organization's tasks of either kind. Deleting such a task also removes the sessions that its runs started.